A `consecutive_failures` count and the timestamps `last_fetched_at` and `next_poll_at` appear together in the example response that the Claude API's beta Archive Federation Issuer endpoint gives for a federation issuer (a registered external OIDC identity provider). Those three fields sit inside the `poll_status` object. The same example has `ca_cert_pem` and `discovery_base` alongside a `type` of `"discovery"`, and these make up the `jwks` object of the returned `BetaFederationIssuer`.